# The `anthropic_rate_limits` Data Source

The Anthropic Terraform provider manages an Anthropic organization and its Claude Managed Agents resources as code. It is in public beta, may introduce breaking changes, and is installed from the source address `anthropics/anthropic`. Its `anthropic_rate_limits` data source returns an organization's rate-limit entries in a read-only list named `items`. Three arguments are accepted, all optional: `group_type`, `max_items` and `model`.

```hcl
terraform {
  required_providers {
    anthropic = {
      source = "anthropics/anthropic"
    }
  }
}

data "anthropic_rate_limits" "all" {}
```

## What an entry holds

Every element of `items` has four read-only attributes. The `id` identifies the rate-limit entry. The `group` describes the rate-limit group that the entry's limits apply to. The `limits` list holds the limiter values for that group, and `models` holds the names of the models that the limits cover.

## The group

A rate-limit group belongs to one of six types, and `items.group` has a nested attribute for each. Every one of them carries an `id`. The `batch` attribute stands for the Message Batches API, `files` for the Files API, `skills` for the Skills API and `token_count` for the Token Count API. The `web_search` attribute stands for the Messages API web search tool, and `model_group` stands for a family of models.

## The limits

An element of `items.limits` pairs two attributes. The `type` string names the limiter type, with `requests_per_minute` and `input_tokens_per_minute_cache_aware` as documented examples. The `value` number is the limit configured for that limiter type.